Adjacent Claude surfaces typically come online during the pilot phase, according to Anthropic's Claude Science adoption roadmap. Medical writing and regulatory groups watching the pilot ask for Claude Cowork and the Microsoft 365 add-ins for their document work. Scientific computing asks for Claude Code for the production pipelines that sit downstream of the analysis. The roadmap advises running these as parallel tracks rather than gating them on the Claude Science pilot.